Drafts that mirror a brand's own sentence length and structure come from Claude reading what the brand has actually published; generic marketing register is what the skill knows already. In Claude Cowork, a phrase like "Match the voice of our recent HubSpot posts" triggers that reading, which happens through the HubSpot connector. The practice is to point to real examples for voice by saying where the published posts live.